**Location fields by citation `type`**

`type` on a Claude API citation determines which pair of location fields the object contains. A citation is the reference attached to a claim in Claude's answer, and its location fields mark where the supporting passage starts and ends.

| `type` | Start field | End field |
| --- | --- | --- |
| `char_location` | `start_char_index` | `end_char_index` |
| `page_location` | `start_page_number` | `end_page_number` |
| `content_block_location` | `start_block_index` | `end_block_index` |

The three rows correspond to plain text, PDF and custom content documents. Only the page fields end in `_number`, while the other two pairs end in `_index`.